Anthropic's first-party model lifecycle applies to one of the AWS routes to Claude, and that route also skips Bedrock-style identifiers. Claude Haiku 5.5 goes by `claude-haiku-5-5` there, not `anthropic.claude-haiku-5-5`, because the IDs come from the Claude API. For a model with a Claude API alias, the dateless form applies. The service that behaves this way is Claude Platform on AWS.